During setup of the Claude for Manufacturing plugin, commercial rate values are stored apart from the plant profile. Values are saved at `rates_path`, and the profile saved at `profile_path` carries nothing about a rate except its state. The export folder is never a destination. If nothing can be written, Claude is to report that, print both and go no further. The `onboarding` skill takes the two file locations from `plant_setup.py find` and has Claude write the files before the two pages.